`phone:delete:call_queue_member` is the granular OAuth scope shared by two Zoom Phone call queue endpoints, Unassign a member and Unassign all members. The scopes reference in the Zoom plugin, a partner-built Claude plugin in anthropics/knowledge-work-plugins, also gives `phone:write:call_queue_member` for Add members to a call queue and `phone:read:list_call_queue_members` for List call queue members. Each of the three scopes is listed with an `:admin` or `:master` suffix.